An admin who knows the API host of a US Datadog account can find the matching connector entry in Claude Tag from it. The host `api.ddog-gov.com` belongs to Datadog (US1-FED). For `api.us5.datadoghq.com` the entry is Datadog (US5), and for `api.us3.datadoghq.com` it is Datadog (US3). Accounts on the default US1 site, at `api.datadoghq.com`, use the entry with no site suffix, labeled "Datadog". A key from one site does not work on another.